# Decision guide: upgrading from Claude Pro, Max, or Ultra to the Team plan

Someone with an individual Claude subscription who moves to the Team plan has two questions to answer: whether to keep the personal subscription, and where that subscription was bought.

## Should the personal subscription stay active?

If it should, check the opt-out box labeled "Keep your personal account separate" in the team-creation flow during the upgrade. Otherwise, what happens to the subscription in an in-place upgrade depends on the place of purchase.

## Where was the subscription bought?

| Purchased through | What an in-place upgrade to Team does | Refund timing |
|---|---|---|
| Anthropic directly | The individual subscription is cancelled automatically, and the unused portion of the billing period is refunded on a prorated basis. | The refund is issued about 24 hours after the Team payment goes through. Depending on the bank, it can take several more business days to show on the statement. |
| Google Play | Anthropic asks Google Play to cancel the subscription and refund the unused time. | The refund usually takes one to two weeks. |

Google Play subscribers have one follow-up task. They should look at the subscription in Google Play and cancel it there if the plan is still active.

Subscribers who signed up for Pro, Max, or Ultra through the Apple App Store are a separate case, because in-place upgrades work differently for them. The two rows above don't describe an App Store subscription; the Claude Help Center article "Get started with the Team plan" has more information on that case.